**An agent that loses access when its token expires**

If an agent on your self-hosted Claude Managed Agents server has access at first and then loses it the moment its token runs out, check which hosts the server allows. The token endpoint's host has to be among them. Without that permission, the server can't perform an OAuth token refresh for the agent.